To pick a role for someone in a Claude Console organization, start from what the person needs to do. Playground access alone calls for `user`. Adding Claude Code points to `claude_code_user`, managing API keys points to `developer`, and managing billing details points to `billing`; each of these also includes the playground. Someone who must manage users needs `admin`, which carries all the other permissions too. These are the five organization-level roles. Claude Enterprise organizations use other roles, among them owners and a primary owner.